Rotating an encryption key, auditing its use, and withdrawing Anthropic's access to it are all actions that require control of the key. For certain data that Claude stores at rest, an organization gets that control by holding the key in its own cloud key service while Anthropic encrypts with it. The feature that provides this is customer-managed encryption keys, or CMEK.